In the closing minutes of an online auction, bidders ask a Claude-powered helper about lots and expect quick replies. The backend sleeps one second after any failure and tries again, and many of those retries fail too.

The helper uses fast mode, meaning Claude API requests with `speed: "fast"`, which has rate limits of its own. Exceeding one returns a 429 error with a `retry-after` header, and the number of seconds in that header should replace the fixed sleep. To spot trouble earlier, log the `anthropic-fast-*` response headers, which track usage against the fast mode limits. The limits themselves appear on the Rate limits page of the Claude Console at `platform.claude.com/spending/rate-limits`. Fast mode is in research preview for Claude Opus 5 and isn't available on Claude Platform on AWS.